**Questions and answers: when does `sec-default` get skipped?**

*What is being skipped?* Claude Code runs the plugin hooks on an event as a chain. The `sec-default` mod, the security default for organizations, hooks many events, yet the copy built into Claude Code avoids some chains where it has nothing to add.

*Which events qualify?* `env.get`, `command.describe`, `tool.describe`, `tool.offer`, `agent.offer`, `agent.report`, `attribution.text`, `prompt.section`, and the `vcs` events apart from `vcs.diff`. The condition is that the built-in copy is the only plugin hooking the event. The shortcut covers a `$.env.get` call and the engine's own raises of the others, and the answer is then the engine's.

*What about `tool.judge`?* Where no hook but that copy's could run, the engine does not raise it.

*Does telemetry follow a similar rule?* It depends on the company. With just the built-in `sec-default` copy and the built-in telemetry plugin on `telemetry.log`, a session that has no collector skips the chain. Add another plugin's hook there, and event records go through the chain, collector or not.

*What if the mod is loaded from a folder?* Then four hooks must be deleted from it: `state.set`, `turn.step`, `tool.run` and `!ui.resolve`. The built-in copy has them read as absent until needed, but under another name they are always present and stop nothing. Left in, they route nearly every event through the copy, each model request among them, and `$.vcs.diff` yields no patches for other plugins.